Shipping features in hours instead of days is possible, Anthropic claims, for teams that master the coordination of AI agents across the software development lifecycle. Productivity gains across a whole organization are the prospect for companies that take agentic coding past their engineering teams and into less technical roles. Anthropic states both claims in the 2026 Agentic Coding Trends Report.